Claude Fable 5.2 has no published size for the tool use system prompt, the text that the Claude API includes automatically when a request provides tools. A developer pricing a tool-using request on such a model cannot look the number up, yet an estimate is still available. The feature for this is token counting, which estimates a request's input tokens, tools included, for listed and unlisted models alike.